**What does a portfolio analysis cover in BlackRock Advisor Center for Claude?**

The connector's listing names five areas of portfolio analysis: asset allocation, exposures, expenses, risk factors, and concentration. For risk specifically, BlackRock Advisor Center can show an advisor what drives it at four levels, which are holdings, asset classes, sectors, and factors. A broad review can start with the listed prompt "Review this client portfolio and tell me what stands out". An advisor who wants the sources of risk can use another listed prompt: "What's driving the risk in this portfolio, and which holdings contribute most?"